**Our Claude Enterprise MCP tunnel runs on three hosts. Is one good log line on one of them enough?**

By default it isn't. With several clusters or hosts, read the log of `mcp-proxy`, the tunnel stack's proxy, on every one. Have a member ask Claude to use the connector's tool again and again until each host shows a new `request completed` line. On a Docker Compose host, run this within 2 minutes of a call:

```bash
docker compose logs --since 2m mcp-proxy | grep "request completed"
```

A status of `200` or `202` marks success. There is one exception: if the procedure you're following names a particular install to test, test that install rather than all of them.